After a competitor launches a suspiciously similar garden sprinkler, the manufacturer's IP counsel needs to know which materials to assemble before comparing the company's patent with the rival product. The `/claim-chart` skill in the litigation-legal plugin of Anthropic's claude-for-legal repository answers this for its patent mode, where Claude maps claim limitations element by element.

The skill has Claude load the patent, the asserted claims and the specification. Prosecution history is loaded if it is available. The comparison target comes next, which is either the accused-product material or a prior art reference. Finally, Claude loads any Markman order or stipulated constructions, meaning claim constructions that the court has ordered or the parties have agreed on. For the sprinkler dispute, counsel would supply material on the rival product as the target.